**Allowing a command from Claude Code's `Blocked by auto mode` prompt**

When Claude Code v2.1.345 or later shows a `Blocked by auto mode` prompt, Ctrl+X Y lets the displayed command through. The permission may last beyond this one run: where the prompt includes `always allow` or `allow for this session`, the shortcut picks that choice. Replacement shortcuts belong in a `PermissionPrompt` block of `~/.claude/keybindings.json` and must have Ctrl or Alt on their first key. The action they point to is `permissionPrompt:allowBlocked`.